`GET`, modify, `POST` is the sequence for appending one tool to an existing session in Claude Managed Agents (beta). First fetch the session to read its current tools array. Add the new entry to that array, keeping the existing entries with their `default_config`, `configs` and `permission_policy` values. Then send the whole array back while the session is `idle`. The round trip is needed because `sessions.update()` treats the array it receives as a full replacement.